`StopReason` and `StopDetails` are the properties of `BetaManagedAgentsSessionStatusIdleEvent` that explain why a Claude Managed Agents (beta) session went idle. In the C# SDK, `idle.StopReason.Type.Raw()` gives the reason's type, and `idle.StopDetails` can show a refusal. `idle.StopReason.Value` drives control flow: when it is a `BetaManagedAgentsSessionRequiresAction`, the turn is not over and the client goes on reading the stream.

```csharp
case BetaManagedAgentsSessionStatusIdleEvent idle:
    Console.WriteLine($"Idle: {idle.StopReason.Type.Raw()} {idle.StopDetails}");
    done = idle.StopReason.Value is not BetaManagedAgentsSessionRequiresAction;
    break;
```